# Questions and answers: version 0.2.140 of the Claude Agent SDK for Python

**Did the release force a move to mcp 2.x?**
No. It added `mcp` 2.x support alongside 1.x for in-process SDK MCP servers, meaning MCP servers that run inside the application's process. The dependency became `mcp>=1.23.0,<3.0.0`.

**Which MCP behavior depended on the mcp version?**
Tool cancellation on interrupt was listed as supported on mcp 2.x. Annotation naming carried no such condition, because `claude_agent_sdk.ToolAnnotations` accepted camelCase and snake_case hint names on every mcp version.

**What changed for a hand-built `mcp.server.Server`?**
The SDK stopped dispatching JSON-RPC by hand and began serving in-process servers over mcp's own in-memory transport. Hand-built instances gained full fidelity, with resources, prompts and all result content types delivered to the CLI verbatim.

**Was `ClaudeSDKClient` still required for permission decisions?**
It was not. The `can_use_tool` permission callback started working with `query()` and with string prompts. To make that possible, the SDK kept stdin open, giving the CLI a way to send permission requests over the control protocol.

**How could an interface show what a subagent was doing?**
A subagent is an agent to which Claude delegates part of a task. The release added the `forward_subagent_text` boolean to `ClaudeAgentOptions`, matching `forwardSubagentText` in the TypeScript SDK. Turning it on forwards the subagent's text blocks and thinking blocks as stream messages, enough to draw the full nested transcript.

```python
from claude_agent_sdk import ClaudeAgentOptions

options = ClaudeAgentOptions(forward_subagent_text=True)
```